**How to shape a contribution for the MCP Enterprise Interest Group**

The Enterprise Interest Group (Enterprise IG) of the Model Context Protocol (MCP) community collects production experience from enterprise practitioners. These steps prepare material that matches its mandate.

1. **Check for a protocol-level gap.** The group exists to surface requirements that MCP does not yet address at the protocol level. It does not keep a general best-practices catalog. A governance or best-practice pattern is documented only when it reveals such a gap, so identify the gap first.

2. **Write the problem as a problem statement or use case.** The Enterprise IG documents enterprise pain points and production failure scenarios. Failure scenarios are anonymized. Together these documents form an evidence base for deciding which specification work comes first.

3. **State the opportunity next to the pain point.** Every requirement is captured with the enterprise opportunity that it represents, because closing the gap is what unlocks broader adoption and value. Say what becomes possible once the gap is closed.

4. **Place it in a scope area.** Interceptors and middleware are one example. This area explores use cases for intercepting requests and responses in MCP pipelines, including PII redaction, compliance validation, content filtering and hallucination detection. The requirements gathered there may inform future specification work on middleware patterns, which is a possibility and not a commitment.

5. **End with a recommendation, not specification text.** The group channels problem statements and structured recommendations to the relevant Working Groups, and those groups do the specification work. The Enterprise IG neither writes nor owns SEPs (MCP specification proposals).